`earlier_results` is an array in the `json` output of a non-interactive Claude Code run (`claude -p`), available on Claude Code v2.1.353 or later. It lists Claude's answers from earlier turns as strings, oldest first. The array matters when background work starts another turn, because the `result` field then contains only the last turn's text. Claude Code includes `earlier_results` only when Claude answered in an earlier turn.